Hana is a technical admin for Gong at a logistics software company. A colleague setting up Claude Tag asks her for API credentials so Claude can look up customer calls, and her first instinct is to generate them from the account she logs in with every day.

For the Gong connector in Claude Tag, Hana's role is the right one, since a Gong technical admin generates the access key and the access key secret. The account is worth a second thought, though. The key is tied to the admin who created it, so a dedicated admin account should be used where possible, rather than her everyday one. Gong's own guide for creating the credential is at `help.gong.io/docs/receive-access-to-the-api`. She then passes on both values, which go into the connect form under **Organization settings > Claude Tag > Claude's connectors**.